A biotech founder opens his first generated protocol draft and is surprised that it stops after Section 6 of twelve. He asks why the whole document was not written at once.

He is using the clinical-trial-protocol skill from the anthropics/healthcare repository, and the stop is deliberate. Its Protocol Foundation subskill (Step 2) covers only Sections 1-6, about 1,500 lines, so that the output stays well within token limits, the cap on how much text can be produced. The foundation provides the structural framework of the protocol. Later phases append to it, adding intervention details and operational content to complete the document. For the founder, the way forward is to review the foundation and continue to Step 3, which supplies the intervention details in Sections 7-8.